A brewery group's pipeline uploads a build of its inventory plugin and, in the very next step, tries to switch staff over to it. The second step is rejected, sometimes with `409`, once with `400`, and occasionally with `503`.

The organization has content scanning on, and a scan's verdict arrives asynchronously after an upload. Under that condition the Claude Enterprise Plugins API lets `POST /v1/organizations/plugins/{plugin_id}` select only a version that members can be served. A version outside that group is refused with `409 scan_pending` or `400 scan_failed`, so the pipeline should report those two codes as scan rejections.

The `503` is a different case. It is usually temporary, for example when a scan result is unavailable. Retry with backoff, and read the plugin's `served_version_id` before stopping, since it might have changed. If the `503` persists, choose another version or contact support.